Members of an organization see "Claude isn't available for your organization here" in the Claude for Microsoft 365 add-in after their admin disables sign-in from the add-in. Disabling it takes two actions on the Enterprise Admin Console's Office Agents page, and the second is selecting "Save changes". The first is turning off the switch named "Allow sign-in from the Claude add-in".